A team that has only a slide deck showing its visual identity already has enough material for Claude to extract its brand. The same holds for a document of that kind, for a codebase with a design system or component library, and for brand guideline assets (logos, color palettes, typography specs). Any one of these meets the minimum for creating a design system in Claude, a beta feature for Pro, Max, Team, and Enterprise plans. Supplying several of them gives Claude more material to draw on.